**Briefing: uploading and downloading Plugin version files through the Claude API**

Among the Claude API's organization endpoints for Plugin versions, one sends a version's files in and another brings a version's archive out. Each comes with a condition that an administrator should know before calling it.

**Sending files in.** The operation is named Create Plugin Version, and its request line is `POST /v1/organizations/plugins/{plugin_id}/versions`. The Plugin named by `{plugin_id}` is one that the organization owns, and uploading the new version's files adds a version to it.

The condition concerns what members get afterward. Once created, the new version becomes the served version, meaning the one served to members, unless the Plugin's served version has been pinned. Two outcomes are possible:

- Served version not pinned: the version is added and members are served it.
- Served version pinned: the version is added without becoming the served one.

**Bringing an archive out.** Download Plugin Version Archive uses `GET /v1/organizations/plugins/{plugin_id}/versions/{version}/content`. The `{version}` segment picks a single version of the Plugin, and the download is that version's `.zip` archive in exactly the form in which it is stored.

Here the condition depends on where the Plugin comes from. When the Plugin is from a member's personal plugin marketplace, the download can be recorded on the Compliance API activity feed.

**How the two differ.** The upload is a `POST` to the `/versions` path and can change which version an organization's members are served. The download is a `GET` that reaches two segments deeper, to `/{version}/content`, and retrieves a stored archive. Pinning governs the effect of the first call, while recording on the Compliance API activity feed is a possible consequence of the second.